Hitting `max_tokens` or the server timeout is one streaming situation, and a failure on a request that already sent a resumption token is another. In the Claude Messages API, each has dedicated handling under one condition: the request must have turned on a particular beta feature. The first situation is handled by resuming with a token from the `message_delta` event when one is present, and the second by repeating the request with its token unchanged. The beta feature behind both is Resumable Messages.